One log line per 30 frames, about one per second at 30fps, is how often the Zoom plugin's raw video capture example for the Windows Meeting SDK reports on incoming video. A null frame is skipped with an early return before any logging. Both checks live in `onRawDataFrameReceived`, where `frameCount` counts the frames. Changes in raw data status go to a sibling callback, `onRawDataStatusChanged`, which handles the `RawDataStatus` values `RawData_On` and `RawData_Off`.

```cpp
if (!data) return;

int width = data->GetStreamWidth();
int height = data->GetStreamHeight();

if (frameCount % 30 == 0) {
    std::cout << "[VIDEO] Frame " << frameCount
              << " - " << width << "x" << height << std::endl;
}
```